**Recipe: approve only the harmless desktop tools (Python)**

*Problem.* Your agent uses the beta computer toolset in Anthropic's Python SDK, and the desktop has an online store open. You want a person to see every call that could change something.

*Why a simple list falls short.* An order is placed by an ordinary `left_click`, `type`, or `key` call. The `confirm` callable, which approves or refuses each call, gets the tool and its input and never the screen, so it can't tell a purchase button from any other point. Your policy has to follow from the applications Claude can reach. A policy that lists tools to ask about also approves everything unlisted, including tools you implement next month.

*Solution.* List the tools with no effect on the desktop, and ask about the rest.

```python
from anthropic.tools.computer import BetaComputerConfirmContext

NO_EFFECT = {"screenshot", "zoom", "cursor_position", "wait"}


def confirm(context: BetaComputerConfirmContext) -> bool:
    if context.member in NO_EFFECT:
        return True
    detail = shown(context.input.to_dict())
    return ask_user(f'Allow the "{context.member}" tool with this input?\n{detail}')


desktop = MyDesktop(display, confirm=confirm)
```

`MyDesktop` is your driver class and `display` is the desktop it operates. You also supply `ask_user()`, which prompts a person, and `shown()`, which turns the input into text for the prompt. `context.member` holds the tool's name.

*Result.* This version fails closed, because a newly added tool triggers a prompt until you decide otherwise. When the person declines, that call gets an error result and the run carries on. After a declined `type` call, Claude reads: `The user did not grant permission to run 'type'. Do not retry it unless the user asks you to.`